Kwame supervises a consumer clinic and is used to seeing a warning line on top of what his students produce with the legal-clinic plugin from Anthropic's claude-for-legal repository. The guide he just wrote has no such line, and he suspects an error. The absence is intended. The build-guide skill, run as `/legal-clinic:build-guide`, tells Claude not to prepend this label to its output:

```
[AI-ASSISTED DRAFT — requires student analysis and attorney review]
```

That label is for student outputs. Everything build-guide produces is a supervisor-facing configuration artifact, not student work product. The guide file, which configures how the student-facing skills behave, is a supervisor configuration document. It sits next to CLAUDE.md in the plugin config directory, not in a matter workspace, so the config directory is where Kwame should expect to find it.